Justin Wexler, President of Netomi, said that digital teams today spend much of their time designing pages, mapping customer journeys, and optimizing individual conversion points. They decide how customers should experience the brand long before those customers arrive. In his view the role changes when the experience itself can reason: teams then define what the brand stands for, what it wants to achieve, and the trade-offs it is willing to make.